**Vasara: Lithuanian and EU law inside Claude**

Vasara is a plugin in the Claude marketplace built for legal research. Its listing sums up the purpose in one line: "Search case law and legislation across Lithuania and the EU, with verifiable citations." The listing says that the plugin gives Claude direct access to Lithuania's primary legal sources and that the citations are ones Claude can verify.

Coverage falls into two bodies of material. The first is legislation, which takes in Lithuanian national legislation together with EU regulations and directives. The second is case law, drawn from five courts. Three of them are the Constitutional Court, the Supreme Court and the Supreme Administrative Court. The other two are European: the Court of Justice of the European Union (CJEU) and the European Court of Human Rights (ECtHR). A single plugin therefore reaches both the national and the European level.

Two conditions apply to its use. Vasara is read-only, and the listing spells out what that means: it "doesn't create, edit, or submit anything." A person working with it in Claude can search and read legal material, while drafting changes into a record or submitting a filing lies outside what the plugin does. The second condition is an account. Vasara requires one, and the account may be either free or paid.